When Hiroshi, general counsel at a private software company, set up the corporate-legal plugin from Anthropic's claude-for-legal repository, his practice profile recorded the company's usual cutoff for a significant contract. The draft purchase agreement for his current deal uses a different dollar figure, and he wants to know which number will shape the contract list.

The material-contract-schedule skill tells Claude to use the agreement's. It loads three inputs:

- the purchase agreement draft, for the definition of "Material Contract" and the schedule format
- the materiality thresholds in `~/.claude/plugins/config/claude-for-legal/corporate-legal/CLAUDE.md`
- contract-level diligence findings from the diligence-issue-extraction skill

The thresholds in CLAUDE.md may differ from the agreement's definition. Where they do, the agreement's definition is the one applied, because the schedule supports the agreement's rep that it lists all Material Contracts.